**Which Zoom product fits which transcription job**

Where the audio comes from decides which Zoom product to use, according to the Scribe runbook in the partner-built Zoom plugin for Claude. If a bot has to join a meeting and record before transcription happens, Meeting SDK Linux goes first in the chain. Live meeting media streams and botless live transcription are jobs for `rtms`, not Scribe. Only when the input is an existing file or something held in storage does the work belong on `scribe`, the plugin's skill for Zoom Scribe.